Before Friday, the lead of a small robotics team owes different files to different people. The board maker needs manufacturing files, a colleague reviewing the circuit wants a readable drawing, the purchaser wants to know which components to buy, and a slide deck needs an image of the board. The design lives in KiCad. The PCB Checker for KiCad plugin in the Claude marketplace covers each request. Its listing says Claude exports "Gerber and drill files, a schematic PDF, a picture of the board or a parts list." For this team, the Gerber and drill files go to the board maker, the schematic PDF goes to the reviewer, the parts list goes to purchasing, and the picture goes on the slide. The same listing says the plugin also runs KiCad's own rule checks before a board is ordered.